# The V2 session API of the TypeScript Agent SDK

V2 was an experimental way to hold conversations with Claude through the TypeScript Agent SDK. It last shipped in version 0.2.x, was removed in 0.3.142, and is no longer supported, so it matters today to readers of older code.

Its purpose was to take async generators out of conversation code. An async generator is a function that hands out values over time with `yield`, and using one as input means tracking its state from turn to turn and coordinating each yield. V2 replaced that with a repeating cycle: every turn was one `send()` followed by one `stream()`.

The whole surface came down to three steps:

1. `createSession()` or `resumeSession()` started a conversation or continued one. In code these were imported as `unstable_v2_createSession` and `unstable_v2_resumeSession`.
2. `session.send()` sent a message.
3. `session.stream()` delivered the response.

A minimal session shows all three:

```typescript
import { unstable_v2_createSession } from "@anthropic-ai/claude-agent-sdk";

await using session = unstable_v2_createSession({
  model: "claude-opus-4-7"
});

await session.send("Hello!");
for await (const msg of session.stream()) {
  // handle each message of the response
}
```

The session object also carried context. Repeating steps 2 and 3 on the same object extended the conversation rather than starting a new one. With a `claude-opus-4-7` session, a first turn of "What is 5 + 3?" could be followed by "Multiply that by 2", and Claude remembered the earlier turn that "that" points to. The second turn required only another `session.send()` call and another loop over `session.stream()`.